Uploading or deleting a file, managing a skill or a user profile, and changing a workspace all fall outside one commonly attached policy on Claude Platform on AWS. So do managing encryption keys, managing telemetry destinations, and writing to Claude Managed Agents resources through create, update, archive, delete, process or rotate actions. The managed IAM policy with these exclusions is `AnthropicInferenceAccess`, which covers synchronous inference, batch inference and the read wildcards instead.